**I asked Claude in Slack for a dashboard and got a claude.ai link back. Will that link die when the session ends? And can my teammates open it, or just me?**

What you received is a Claude Tag hosted page: a web page published on claude.ai, with its link posted in the Slack thread. It stays available after the working session ends, so the link keeps working once Claude has finished the task. Viewing isn't limited to the person who asked, because anyone with access to the channel can open the page. When the dashboard needs a change, ask in the thread and Claude updates the page.